**Q: My insurance bill comes every month from the same company, and honestly I'd love to stop looking at it. Why won't the ap-processor skill just pay it?**

The ap-processor skill in Anthropic's Small Business plugin warns against auto-paying recurring bills. Recurrence reveals which account code applies, the skill says, but nothing about whether the amount is right this month. Rate increases arrive inside recurring bills, and an auto-approved payment run is where they slip past. Claude is therefore told to code the bill automatically, include it in the payment proposal, and flag any change in amount. In the skill's example, an insurance bill moves from USD 1,410 to USD 1,690, up 20%. The owner may have agreed to that increase, but the skill notes that often they did not.